Claude Code clients across an organization don't all update at the same moment, so an administrator may need to deploy a new surface name before some clients know it. A client that meets an unfamiliar name skips it rather than failing the settings file. This tolerance applies to the surface names in the array of `strictPluginOnlyCustomization`, the managed setting that blocks skills, agents, hooks, and MCP servers from user and project sources.